**I want users to see what my agent is doing, but not Claude's reasoning. Which setting does that?**

*The agent runs Claude Mythos 5.2 on the Claude API with a handful of tools.*

Set thinking `display: "updates"` and send the `thinking-display-updates-2026-08-18` beta. With both in place, any `thinking` block containing text is a progress update, meaning one of the short notes that Claude Mythos 5.2 writes between tool calls. Your rendering rule becomes simple: show a `thinking` block if it has text, and show nothing if it is empty.

The beta is required. A request with `"updates"` but no beta fails with a 400 `invalid_request_error`, identical to the error for an unknown `display` value, so a missing beta looks like a misspelled value.